Claude Code can trim its display to three things: the prompt you last sent, a single line summarizing tool calls with edit diffstats, and Claude's final response. This is the focus view, switched on and off with `/focus`. How long the choice lasts depends on where you make it. A Remote Control client, on v2.1.281 or later, applies it to the current session alone. The terminal, where fullscreen rendering is required, carries it across sessions unless the `viewMode` setting overrides it.